Naming the device in your request is how a tvOS or visionOS app ends up on the right simulator in Claude Code Desktop. Asking "Build the app, run it on the Apple TV simulator, and check the settings screen." has Claude build the app and brings an Apple TV into the iOS Simulator pane, and an Apple Vision Pro simulator is requested the same way. If you prefer clicking, the controls in that pane let you change to such a simulator, capture screenshots and recordings, or detach it. This needs Claude Desktop v18.35363.0 or newer, and the pane is a macOS public beta.